**Tools for building products and pages from Claude**

Building and managing products and pages is covered by a group of tools in one Claude marketplace plugin. The names that begin with create or add are `create_product`, `create_page` and `add_node`, and each has a delete counterpart in `delete_product`, `delete_page` and `delete_node`. Beside these sit `generate_product`, `generate_plan`, `clone_product`, `apply_theme` and `get_design_system`. All eleven belong to the Productised plugin.